**We have a discount and some credits with Anthropic. Do the per-repo costs in the Claude Code Review analytics already reflect them?**

They don't. In the **Repository breakdown** table at claude.ai/analytics/code-review, costs are estimated at list price, before any discounts or credits. Neither your discount nor your credits are subtracted from those numbers.

The table also has a limited scope: its costs cover only reviews that Claude posted on a pull request. Keep both points in mind when reading a repository's **Avg $/run** value, which is the estimated average cost, before credits, of the reviews Claude posted. For the amount your organization is actually invoiced for Code Review, Claude Code's pull request review feature, refer to your Anthropic bill.